After every Claude Code task, a junior developer named Hana merges whatever comes back first. Some of it is clumsy, some she cannot explain in review, and she is never sure it behaves correctly.

The Claude Code team advises against accepting the first solution and suggests pushing Claude to do better with follow-up prompts. Three work well, one for each of Hana's problems:

- "Grill me on these changes and don't make a PR until I pass your test." This forces Claude to validate her understanding before shipping.
- "Prove to me this works." With this she has Claude diff behavior between `main` and her feature branch.
- "Knowing everything you know now, scrap this and implement the elegant solution." This is useful after a mediocre first attempt.

She types these into the Claude Code conversation as ordinary messages.